Claude Platform on AWS keeps close pace with the Claude API: a new feature is typically available on both the same day. "Typically" is not a guarantee, and some feature limitations apply to the platform. Amazon Bedrock works on its own timetable. Both `bedrock-mantle` and `bedrock-runtime` get features according to the Amazon Bedrock release schedule.